A ferry operator is migrating its Java timetable assistant from Maven to Gradle, so for a while both build files must let it call Claude through Google Cloud.

Claude Models on Google Cloud (Anthropic managed) is the Claude API reached through a Google Cloud project. Java code uses it through `GoogleCloudBackend`, which is in beta, and the build takes two dependencies, both at version `3.27.0`. In Gradle:

```kotlin
implementation("com.anthropic:anthropic-java:3.27.0")
implementation("com.anthropic:anthropic-java-google-cloud:3.27.0")
```

The Maven file declares the same pair under groupId `com.anthropic`:

```xml
<dependency>
    <groupId>com.anthropic</groupId>
    <artifactId>anthropic-java</artifactId>
    <version>3.27.0</version>
</dependency>
<dependency>
    <groupId>com.anthropic</groupId>
    <artifactId>anthropic-java-google-cloud</artifactId>
    <version>3.27.0</version>
</dependency>
```

Whichever build tool runs, the team lists both `anthropic-java` and `anthropic-java-google-cloud`. The client then resolves Google credentials and builds the base URL from the project, location, and workspace ID.